**Code review: a new case for `claude plugin eval`**

A contributor adds a case to a Claude Code plugin's eval suite (Claude Code v2.1.269 or later). The directory `evals/dashboard/` contains this `prompt.md`, plus a `case.yaml` with a `scaffold_script` that writes a `CLAUDE.md` of house rules into the workspace. No grader is defined yet.

```markdown
---
allowed_tools: [Read, Glob, Grep, Skill]
---
Build a sales dashboard and publish it as an artifact.
The data is in evals/dashboard/sales.csv.
```

**No grader.** A case needs at least one grader, a pass/fail check on Claude's output. As submitted, it fails to load with an `invalid case.yaml` error naming `graders`.

**The data path.** A run can't read the eval directory. That rule hides the case definition, its graders and sibling cases from the agent, so the agent can't open this path either.

**The scaffold.** A `scaffold_script` runs only when `--scaffold` is passed for that run. Even then the `CLAUDE.md` won't take effect: no `.claude/` directory, `CLAUDE.md` or `.mcp.json` loads from inside or above the workspace, including one the script wrote. `add_dirs` isn't a workaround, since it grants read access only.

**Tools.** If building the dashboard needs anything beyond the read-only set, adding names to `allowed_tools` won't provide it, and neither will a skill's own `allowed-tools` frontmatter. The person running the suite passes `--allow-tools` for that run. One exception: a mod in the plugin can still allow a call beyond a grant, unless Claude Code's built-in guard blocks it.

**Publishing.** The Artifact tool is off in eval runs, so grade only what the skill produces before it would publish.